An operations lead runs invoice-routing automations on Claude Fable 5.2 and finds the end-of-run reports heavy going. Before changing the prompt, he wants to know what improvement is realistic.

Anthropic offers system prompt text headed "Communicating clearly," which tells the model to write self-contained messages in plain words for a smart reader who hasn't seen the tool calls or files. In Anthropic's tests on agentic tasks, it made Claude Fable 5.2's final reports less dense and cut down on semicolons. On workflow automation tasks, the category closest to his, sentences got shorter as well.

The text is meant to be adapted to the product and its readers. He can describe his audience of accounts staff and, if useful, add instructions on length or required details:

```text
Keep the report to one screen. Name every invoice you could not route.
```